**Connections in Claude Tag for marketing channels**

Claude Tag puts Claude to work in the Slack channels a marketing team already uses. A prompt is an ordinary Slack message that tags `@Claude`. You paste it in the channel where the work lives, such as an intake channel where other teams post requests, a campaign channel during a launch, or the channel where lead numbers are discussed. Claude reports its progress in that thread, and the finished result arrives in the same thread.

What Claude can do in a channel depends on the channel's connections, which link it to outside tools. Marketing work falls into four cases:

| Connection | Example tools | What it supports |
| :- | :- | :- |
| None | — | Recaps, drafts and brand voice rules, which work on Slack content alone |
| Knowledge and docs | Google Drive, Notion, Confluence | Answers to policy and process questions |
| Go-to-market | HubSpot, Salesforce | Reading CRM records like contacts, leads and deals |
| Data warehouse | BigQuery, Snowflake | The queries behind a metrics digest |

The knowledge and docs case carries a condition. Claude can answer a question about event sponsorship, approval for logo use or ownership of customer stories when the answer is written in the team's connected docs. The reply then appears in the thread where the question was asked.

To learn which connections a channel has, post this message in it:

```text
@Claude what can you access from this channel?
```

If a connection you need is absent, an admin can add it to the channel.